**The `bedrock` example (Anthropic Terraform provider)**

`bedrock` is the Claude Managed Agents example in anthropics/terraform-provider-anthropic that targets Amazon Bedrock, where it creates an agent, a memory store, and a memory. It differs from the other Managed Agents examples in two ways. It needs AWS credentials, whereas the others need an API key or profile for the target workspace. It also takes the variables `aws_account_id`, `aws_region`, and `agent_role_arn` instead of `organization_id`.